**How do I remove a Skill I no longer want through the Claude API?**

*I've got a Skill I'm done with. Which HTTP call gets rid of it?*

Use the Claude API's Delete Skill endpoint. It is an HTTP request with the `DELETE` method, sent to the path `/v1/skills/{skill_id}`, where you replace `{skill_id}` with the unique identifier of the Skill you are removing.

```
DELETE /v1/skills/{skill_id}
```

For a Skill whose ID is `skill_01JAbcdefghijklmnopqrstuvw`, the request goes to `/v1/skills/skill_01JAbcdefghijklmnopqrstuvw`. With curl, you select the method by adding `-X DELETE`. When the deletion succeeds, the API answers with a `DeletedSkill` object whose `type` is `"skill_deleted"`.